A session resource in the Claude API beta can be one of three kinds: a GitHub repository, a file or a memory store. Each kind has a type of its own:

```
BetaManagedAgentsGitHubRepositoryResource
BetaManagedAgentsFileResource
BetaManagedAgentsMemoryStoreResource
```

The first corresponds to the GitHub repository, the second to the file and the third to the memory store. One union type covers all three possibilities, and its name is `BetaManagedAgentsSessionResource`.